**Worked example: a lint rollout with one local exception**

A developer on the Max plan wants every service moved to a new lint config. She uses Projects, which is in public beta on Pro, Max, Ultra, Team, and Enterprise plans. She knew classic projects, which group conversations and reference files without threads, so she first reads Anthropic's launch post, "Projects redesigned: from folder to conversation". It describes the thinking behind turning a project into a conversation with Claude.

In the project conversation she writes, "Bring every service up to the new lint config." Claude can run a thread per repository, each with its own pull request. She hasn't let Claude run anything on her computer, so these are cloud threads, and behind each one is a Claude Code cloud session. When she wonders how the threads get to GitHub, or about auto-fix on their pull requests, the answers come from Claude Code in the cloud, because its GitHub access options and auto-fix are part of how these threads work.

The first threads stall because the linter isn't installed. Installing tools for cloud threads is the job of a setup script in the cloud environment, the configuration that those threads run with. She adds a script that installs the linter, sends one thread as a check, and then sends the remaining repositories as new threads.

Two repositories need a test service that only her laptop can reach. For those she turns to agent view in Claude Code, which runs and tracks several sessions on her own machine and suits work that depends on tools or services reachable only from there.